A single baseline build is a weak reference point when a Claude-powered app's tuned prompt stochastically generates the artifact that the eval scores. One hill-climb showed how weak. Every prompt edit had been compared against one build of the baseline. Rescore noise, the variation from scoring the same build again, was near ±1.4 on the train mean. Three builds from the same prompt, however, spanned ~7 points. The loop could not tell any of its edits from the default.